**Q: My background job writes long manuals with nobody watching. What keeps a resumable turn from running up a bill?**

A limit that you set for the turn. With Resumable Messages (Claude API beta, header `resumption-2026-10-08`), one turn can pause many times, and each request that resumes it counts the earlier output as input. The API bills every request that it serves, retries included. An unattended job should therefore stop at its own limit, even when `stop_details.resumption` still offers an `available` token.

A simple form is a cap on resuming requests: choose a number that suits your budget, count each request in the turn, and leave the loop once you reach it. If someone might approve more work afterward, keep the request, the complete blocks, any `container` ID and the last token, which expires after 24 hours.